The offset self-check, also called the clock-skew check, follows the time questions in Step 4 of the Claude for Manufacturing `onboarding` skill. Claude takes one event that was recorded in two systems, converts both timestamps using the time declarations just captured, and reports the observed skew between them. A non-zero skew means the declared configuration is wrong. According to the skill, catching that error during setup is the entire point of the step.